**When I list groups in Claude Enterprise, can I see which roles each one has from that same response?**

Yes, as IDs. The Admin API's `GET /v1/organizations/rbac_groups` returns `data`, `has_more` and `next_page` at the top level, and every group inside `data` includes `role_ids`, an array of `rbac_role_`-prefixed IDs. The remaining fields are `type` (`"rbac_group"`), an `rbac_group_`-prefixed `id`, `name`, `source_type`, `created_at` and `updated_at`:

```json
{
  "data": [
    {
      "type": "rbac_group",
      "id": "rbac_group_01UvWxYzAbCdEfGhIjKlMn",
      "name": "Engineering",
      "source_type": "direct",
      "role_ids": ["rbac_role_01CdEfGhIjKlMnOpQrStUv"],
      "created_at": "2026-03-18T10:01:42Z",
      "updated_at": "2026-05-02T08:55:09Z"
    }
  ],
  "has_more": false,
  "next_page": null
}
```

The request requires the `read:rbac_groups` scope.